The first successful sync is the point where an Argo CD Application, reused for the replacement of a compromised Claude Enterprise MCP tunnel, gets back automated sync and its earlier `setup.skip` value. Until then it runs with `setup.skip: false`, so write the old value down. The Application's name can stay, since its stack is stopped. With or without Argo CD, kept Helm values need the new tunnel's details once the Owner has created it and before installation: the new token's Secret in `tunnel.connectTokenSecret`, the domain in `tunnel.domain`, and the ID in `tunnel.id`.